# Four Reads That the PagerDuty API Lacks, and What Replaces Them

The endpoint reference for the `pagerduty-api` skill in Anthropic's `claude-tag-plugins` repository flags four places where PagerDuty offers no direct read. In each case the data is reached another way.

| Wanted | How it is written | What is missing | Where to read it |
|---|---|---|---|
| Past responder requests | `POST /incidents/{id}/responder_requests` | No GET | `responder_request_log_entry` in the incident's log entries |
| Past status updates | `POST /incidents/{id}/status_updates` | No GET | `status_update_log_entry` in the incident's log entries |
| A service's integrations | `POST /services/{id}/integrations` | No list GET | `GET /services/{id}?include[]=integrations` |
| One user's actions | Not applicable | No per-user log-entries endpoint | `/log_entries` over a time window, filtered on `.agent.id` client-side |

A responder request adds responders to an incident. Its body holds `requester_id`, `message` and `responder_request_targets`, and each target is a `user_reference` or an `escalation_policy_reference`. A status update goes out to subscribers, provided that Status Dashboard is enabled.

An integration is a routing key for monitoring systems. It is created with `{"integration":{"type":"events_api_v2_inbound_integration","name"}}`, and its `integration_key` field is the routing key for the Events API.

Three of the four workarounds depend on log entries, each of which has a `type`. Besides the two types in the table, the values are `trigger_log_entry`, `acknowledge_log_entry`, `unacknowledge_log_entry`, `assign_log_entry`, `escalate_log_entry`, `notify_log_entry`, `resolve_log_entry`, `snooze_log_entry` and `annotate_log_entry`. Entries of type `notify_log_entry` carry a `.channel.type` whose value is `sms`, `phone`, `email` or `push_notification`.